A platform administrator wants Claude Code to stop deleting files while still running tests in the shell, and he nearly blocks the shell altogether. A scoped deny rule fits better:

```
Bash(rm *)
```

Claude Code checks scoped deny rules, and all allow and ask rules, when Claude attempts a call. They don't change which tools Claude sees, so the cached prefix, the start of the request reused from the prompt cache, stays intact. Only a deny rule that matches in the tool-name position blocks an entire tool: a bare name like `Bash`, the equivalent `Bash(*)`, or a tool-name glob like `"*"`. The glob `"mcp__*"` blocks only MCP tools in the same way. When tool search is unavailable or disabled, those whole-tool rules remove definitions and invalidate the cache.